**Claude won't use Chrome in my Claude Science chat. I disconnected my remote server, so why is it still unavailable?**

Disconnecting doesn't bring it back. Claude can't use Claude in Chrome in a Claude Science chat whose only machine is connected with remote control, the method where one command on a server, lab machine, or cluster connects it over HTTPS. The restriction stays on that chat even after you disconnect the machine.

To use Chrome, start a separate chat. For example, keep the analysis on your lab server in the original chat and ask for the browser work in the other one.